**Changes to whether members can create API keys**

An organization setting controls whether members are allowed to create new API keys, and changes to it show up in the Claude API's compliance activities. After calling `GET /v1/compliance/activities`, inspect the `updates` of each `ClaudeOrganizationSettingsUpdated` activity. Comparing `previous_value` with `current_value` shows the direction of the change, though both fields are optional and can be null rather than a boolean. This setting's entries are labeled with the `type` value `api_key_creation_enabled`.